The Java team behind a regional theater's seat-and-show assistant is preparing a pull request that routes Claude traffic through Google Cloud. A reviewer asks why the build file gains two Anthropic entries instead of one.

In Java, Claude Models on Google Cloud (Anthropic managed) is reached through `GoogleCloudBackend`, which is in beta. It resolves Google credentials and builds the base URL from the project, location, and workspace ID. The install declares two artifacts, both at version 3.27.0.

Gradle:

```kotlin
implementation("com.anthropic:anthropic-java:3.27.0")
implementation("com.anthropic:anthropic-java-google-cloud:3.27.0")
```

Maven:

```xml
<dependency>
    <groupId>com.anthropic</groupId>
    <artifactId>anthropic-java</artifactId>
    <version>3.27.0</version>
</dependency>
<dependency>
    <groupId>com.anthropic</groupId>
    <artifactId>anthropic-java-google-cloud</artifactId>
    <version>3.27.0</version>
</dependency>
```

Whichever build tool the theater uses, both entries stay in the pull request.